The founder of a tutoring company on a Claude Team plan wants Claude to understand the business, so she writes several paragraphs of company history and reasoning to apply to all staff conversations. Before saving them as organization instructions, she should cut the text down. Organization instructions, which Owners and Primary Owners on Team and Enterprise plans set for chat, Claude Cowork, and Claude Code, are included in every message sent by everyone in the organization. Shorter instructions therefore help keep conversations efficient. Direct, specific guidance serves better than lengthy explanations, even though the text area accepts up to 3,000 characters. A paragraph on why brevity matters to busy tutors can shrink to "Prefer concise responses under 300 words. Use bullet points for lists with three or more items."